**Q: I clicked "Draft a support case" in the Claude for Government admin portal yesterday and haven't heard back. How long until Anthropic sees it?**

Anthropic support hasn't received it unless you sent it yourself. **Draft a support case** is an option that can appear under an answer in Ask Claude, the question panel in the admin portal. Clicking it has Claude write a case for Anthropic support, but Ask Claude doesn't send the draft.

To send it, click **Copy and open Support**, then paste the draft into Anthropic's support chat. Keep in mind that the support chat is outside the Claude for Government FedRAMP High boundary.